Marcus runs operations for a warehouse team. He wants Claude quiet in the social channel on Slack and active in the shipping-problems channel, and he is looking for the control that governs this.

Claude Tag gives every Slack channel a **How Claude participates** setting, which determines when Claude replies to that channel's messages. It offers four options:

- **Only when @-mentioned**: Claude waits for a person to tag it, though it can still reply untagged in threads it has joined.
- **Respond automatically**: the default, under which Claude may answer messages it judges warrant a reply.
- **Always awake**: the same replies, and Claude keeps reading however quiet or busy the channel gets.
- **Start a thread session for every top-level message**: a working session opens under a workspace member's new top-level message, with some exceptions.

Marcus picks an option separately for each channel.